**What will my team see after I switch Security Center off?**

*Before disabling the Security posture page in claude.ai for a while, I'd like to warn people. Do viewers keep seeing the last results? Does the page vanish?*

Neither happens. While the page is turned off, every member who can see it gets no results and sees the message **Security Center is off**.

The difference between members is the **Turn on** button. It appears only for those who can turn the page off and on: an **Owner**, a **Primary owner**, or a member whose custom role has **Owner access**. Members with only **Can view** or **Can manage** get no button. Include API users in your warning, because the Compliance API's Security posture endpoint returns 404 for your organization while the page is off.